**How long searched tool definitions are kept**

Nothing remains in storage once the response is returned: the definitions that a Claude API request supplies are examined in memory, one call at a time, by a search that Anthropic runs on the server side. That handling belongs to the tool search tool, which discovers tools for Claude on demand. The feature is ZDR eligible, where ZDR stands for zero data retention, with the exception that Covered Models are subject to restrictions.